Regional teams at a museum audio-guide company each have their own Anthropic organization, and the organizations are already linked in the Verification Portal. An assistant has begun scheduling a signing session with every regional admin so that each can agree to the no-retention terms.

One session is enough. When a company offers zero data retention (ZDR) to end customers from several linked organizations, an admin accepts the terms once, and does so in an organization on the Claude API. That acceptance covers every linked organization set to **Customer use**, with one exception: HIPAA-ready organizations are left out. A better use of the assistant's time is to confirm which regional organizations are set to **Customer use**, since the single acceptance extends to those, and to note any that are HIPAA-ready.